Three requests lead straight to the Anthropic account team: covering your own team's work in an internal organization, using a single user profile across the application, and setting up a bucket and key that a customer owns. A fourth task, obtaining the eligibility list, also works differently. Together these are the four further differences, after initial setup, in offering Enterprise Frontier Safeguards (EFS) through Claude Models on Google Cloud (Anthropic managed) or Claude Platform on AWS.